**Q: We're up to a few dozen skills and the directory is getting crowded. I figure the scan is recursive, so subfolders by topic are okay?**

The scan isn't recursive. Claude Managed Agents (beta) looks exactly one directory level below the root `.claude/skills` of a mounted GitHub repository when a session starts. A topic folder adds a second level and pushes the skill out of range:

```
.claude/skills/tools/code-review/SKILL.md   (too deep, not found)
.claude/skills/code-review/SKILL.md         (found)
```

In the first path, `tools` occupies the position where the skill's own directory should be. Keep every skill directory as a direct child of `.claude/skills`. Subfolders inside a skill are a different matter: a skill may carry supporting files such as `scripts/run_checks.sh` beneath its own directory, provided `SKILL.md` sits at the top of it.